# Questions about credentials in the Anthropic Ruby SDK

**Must the API key be passed to the client in code?**
No. `Anthropic::Client.new` falls back to the `ANTHROPIC_API_KEY` environment variable. Writing `Anthropic::Client.new(api_key: ENV["ANTHROPIC_API_KEY"])` only spells out the default.

**Does any kind of key need extra setup?**
Yes. A personal or service account key that is scoped to the organization needs the workspace ID sent along with requests, in the `anthropic-workspace-id` request header.

**Are API keys the only way to authenticate to the Claude API?**
They are one option among several. Workload Identity Federation is another, and a developer can also sign in with the `ant auth login` command, which stores an access token.

**Will the Ruby SDK keep that stored token fresh?**
It won't. Renewal is outside what the SDK does, and once the token has expired, requests come back with an authentication error.

**What renews it, then?**
This command:

```bash
ant auth print-credentials --access-token > /dev/null
```

Renewal happens only when the token is already expired or has 2 minutes or less remaining. In that case the command obtains a new token and saves it.

**Why send the output to `/dev/null`?**
The redirect stops the token from showing up in the terminal or in logs.

**Does the Ruby process need a restart afterward?**
No restart is needed, because the SDK picks up the new token with its next request.

**What if the command prints a warning that renewal failed?**
Run `ant auth login` and sign in once more.